A numeric column read through the Redshift Data API arrives as a string, as do varchar, char, text, date, timestamp and super values, all under the key `stringValue`. Anthropic's claude-tag-plugins redshift-api reference puts integers (int2, int4, int8) under `longValue`, floats (float4, float8) under `doubleValue`, bool under `booleanValue` and varbyte, encoded as base64, under `blobValue`. A NULL of any type appears as `{"isNull": true}`. Parsing code therefore inspects the one key in each cell, such as `{"longValue": 42}`, as it walks the result's `Records[]` array.